**Q: My Claude Managed Agents agent only ever needs to read a couple of sites that I already know. I see two places where domains could go, one on the tool and one on the environment. Which one do I fill in?**

Possibly both. When the sites are known in advance, add them to the `allowed_domains` setting of the web tool you enabled (`web_search` or `web_fetch`). If the environment, meaning the sandbox config, uses `limited` networking, add the same sites to its `allowed_hosts` as well, since `limited` confines the web tools to the hosts in that list. Note the side effect of the second step: a host in `allowed_hosts` is also opened to the sandbox itself, so the entry grants more than web tool access.